`isMeetingRequest` is the boolean that the Meeting Request Extractor, a TypeScript listener in the Claude Agent SDK email agent demo, checks right after its model call. The object `details` holds Claude's structured answer from `context.callAgent`. If the flag is false, the handler stops, so an email that matched the subject keywords without being a real meeting request gets no notification, no label and no star.

```typescript
if (!details.isMeetingRequest) return;
```